Claude Fable 5.1 and Claude Mythos 5.1 have the same token limits, according to Anthropic's changelog. The context window, meaning the amount of text a model can work with at once, is 1M tokens by default on both models. The maximum output, meaning the longest response the model can generate, is 128K tokens on both.